**Custom code and integrations: does Tessera AI handle them at cutover?**

Tessera AI's Claude Marketplace listing says its agents remediate custom code and integrations. The stated purpose is that mission-critical functions survive the cutover, the point in a migration when a company switches from its old systems to the new ones. The listing presents this under the heading "Keep the business running." That the agents keep those functions working through the switch is Tessera's claim about its Claude-powered platform, and it is part of the company's wider pitch of modernizing with less risk to core operations.